The not-allowed names in the Claude Managed Agents (beta) branding guidelines come in two pairs. One pair is "Claude Code" and "Claude Code Agent". The other is "Claude Cowork" and "Claude Cowork Agent". A partner that references Claude in its integration may use none of the four. Adding the word "Agent" to either product name does not make it acceptable. Claude branding itself is optional for partners, and allowed wording such as "Claude Agent" is available to those who want it.